**Q: Isn't the server prefix on MCP tool names just decoration? My Agent Skill says "use bigquery_schema" and I assumed the bare name was enough.**

The prefix does real work. When a Skill names an MCP (Model Context Protocol) tool without its server, Claude might fail to locate the tool. The risk is greatest when several MCP servers are available at once, for example a `BigQuery` server alongside a `GitHub` server.

Change the bare name to the `ServerName:tool_name` form:

```markdown
Use the BigQuery:bigquery_schema tool to retrieve table schemas.
```

Multiple servers make the failure more likely, but the rule for Skill authors is not limited to that case. Always include the server prefix, whether one server is connected or many.